**One workflow run in Claude Managed Agents costs about the same as one agent turn, doesn't it? I was going to skip the budget, or just put in "500".**

It doesn't. A workflow run executes a program that the agent writes to run many agents in phases, and every one of those agents uses tokens. Token use therefore grows with the run. Set a session budget whenever dynamic workflows are on, and remember that they are on by default on the beta `multiagent_20261001` type.

Check the unit before you enter a number: the budget's amount is in cents, so "500" is $5, not $500. If keeping cost down matters more than the fan-out, turn the feature off with `workflows: {"type": "disabled"}`.